**Q: We script everything. Can I set up an EFS bucket on Google Cloud Storage purely through the Admin API and skip the Claude Console?**

Not entirely, because the Terraform file comes from the Claude Console. Enterprise Frontier Safeguards (EFS) customer-owned storage, in beta, offers two routes for Google Cloud Storage. On the Admin API route, you register the bucket with the API, create it with the Terraform file from the Console, and then activate it with the API. On the Console route, you create the bucket with Terraform and connect it in the Claude Console. Either way, Terraform creates the bucket in your own cloud account.